Having a fix ready does not change how an outside developer contributes while the beta lasts: a pull request from outside the project is not accepted in that period. The accepted route is a bug report filed as a GitHub issue. This policy applies to Claude for Foundation Models, the beta Swift package for running Claude through Apple's Foundation Models framework, whose tracker is in the `ClaudeForFoundationModels` repository.